**Q: As I understand it, srt can run inside an unprivileged Docker container on Linux, but only by giving up a good deal of security. Have I got that right?**

You have. The Linux implementation of Anthropic Sandbox Runtime (srt) provides strong filesystem and network isolation, and it also includes a mode called `enableWeakerNestedSandbox`. That mode lets srt work inside Docker environments without privileged namespaces.

According to the srt README, the option considerably weakens security. It should be used only in cases where additional isolation is otherwise enforced, so check that something besides srt is isolating the workload before you turn `enableWeakerNestedSandbox` on.